The `skill-creator` skill in anthropics/claude-plugins-official describes making a skill as an iterative loop. First comes a decision about what the skill should do and roughly how. A draft follows, then a few test prompts, which are run by Claude with access to the skill. Claude helps the user evaluate the results both qualitatively and quantitatively. The skill is rewritten from the user's feedback and from any glaring flaws that the quantitative benchmarks expose, and the cycle repeats until the result is satisfactory. As a last step, the test set is expanded and tried again at larger scale.